Pressing the up arrow in Claude Code, searching with `Ctrl+R`, or completing a shell command after `!` all draw on a stored list of your earlier prompts. Every entry carries its timestamp and project path. The retention sweep normally leaves this list in place until you remove it yourself, but under the HIPAA configuration each sweep drops entries that are older than `cleanupPeriodDays`. The list lives in `history.jsonl` under `~/.claude/`.